**Q: Am I right that an evaluated permission in Managed Agents session events comes down to three outcomes: allowed, ask first, or denied?**

Yes. In the beta Claude Managed Agents session Events API, the type for an evaluated permission is `BetaManagedAgentsAgentEvaluatedPermission`, and it is defined with three string values:

```
BetaManagedAgentsAgentEvaluatedPermission = "allow" or "ask" or "deny"
```

The values are lowercase strings, so code that branches on the evaluated permission compares against `"allow"`, `"ask"` and `"deny"` exactly. It isn't a boolean, because `"ask"` sits alongside `"allow"` and `"deny"` as a third value.